**I'm new to Terraform and want to turn on an Anthropic federation rule for a workspace. Do I have to paste both IDs in by hand, or can one come from another resource?**

One can come from another resource, and the documented example for `anthropic_federation_rule_workspace` in the Anthropic Terraform provider does exactly that:

```terraform
resource "anthropic_federation_rule_workspace" "example_federation_rule_workspace" {
  federation_rule_id = anthropic_federation_rule.example_federation_rule.id
  workspace_id       = "wrkspc_01AbCdEfGhJkLmNpQrStUvWx"
}
```

Here `federation_rule_id` is a reference, `anthropic_federation_rule.example_federation_rule.id`, which reads the ID of an `anthropic_federation_rule` resource named `example_federation_rule`. The `workspace_id` argument is written differently: it is a quoted string literal holding a tagged workspace ID, recognizable by its `wrkspc_` prefix. That value is a placeholder, so substitute the ID of your own workspace.